# Decision guide: which "Send to" activity to read in the Claude Compliance API

Members can use "Send to" on a Claude artifact to involve a partner, meaning a third-party application listed in Claude's connector directory. The activity feed at `GET /v1/compliance/activities` has two activity types for this feature, and they answer different questions.

**Read `claude_artifact_partner_send_requested` to learn that a member asked Claude for a copy.** This activity (`ClaudeArtifactPartnerSendRequested`) means the member asked Claude to make a copy in a partner application. It is recorded whether or not Claude made the copy. Because the member's Claude app reports these requests, some may go unrecorded, so a missing entry does not show that no request happened.

**Read `claude_artifact_sent_to_partner` to learn that an export was offered.** This activity (`ClaudeArtifactSentToPartner`) means a file exported from the artifact was made available over a temporary link for the chosen partner to fetch. Each send produces one activity in the artifact owner's organization, with the sending member as actor.

**Neither activity confirms arrival at the partner.** The sent activity is written whether or not the partner retrieved the file, the partner's own import lies outside the record, and the file's name and contents are not captured.

**Identifying the partner differs between the two.** Both use `partner_mcp_directory_server_id`, the tagged ID of the partner's MCP directory listing (the listing's public ID). The request activity always includes it, together with `claude_artifact_id`. On the sent activity it is optional and is absent when the app did not report a valid listing ID. In both cases the value comes from the member's Claude app and is not independently verified.